A quantitative researcher at a trading firm wants workforce signals fed straight into her own systems. She is curious where one data provider said it was heading.

Anthropic's case study on Aura Intelligence, which uses Claude in Amazon Bedrock for workforce analytics, describes the company's direction at the time it was written. Aura was launching APIs, which are interfaces that let software connect to a service, with major high-frequency trading hedge funds. It was also developing new sentiment analysis capabilities. Technical leader Setareh Lotfi stated the goal for reporting: "We want to automate these reports and ensure people can access insights as quickly as opening their email, rather than building reports from scratch."